The marketing staff at Omar's company use a campaign-brief skill almost entirely in claude.ai chat. When Omar, their administrator, splits skill usage by product, the chat row shows many users but an empty value column.

```http
GET /v1/organizations/analytics/skills?date=2026-07-08&group_by[]=product
```

This is the Claude API's Get Skill Usage endpoint, which needs a Claude Enterprise plan and a `read:analytics` API key. The empty column is `attributed_list_price`, the list-price value of requests attributed to a skill. It comes only from request-level attribution in Claude Code, Cowork and Office Agent. Chat usage in claude.ai has no request-level attribution and contributes nothing, so the field is null on `chat` product rows. On ungrouped rows it covers only the Claude Code + Cowork + Office Agent share, and it is null when no attributable usage exists. Ranking by it understates skills used mostly in chat.